# Handover note: the analyst agent and the build team

You are inheriting two agents on Claude Managed Agents (beta), both managed through the Python SDK. Here is what to know before touching their `multiagent` fields.

**The analyst.** It works alone and consults an advisor, a model it can ask mid-turn. It used to be on the older `coordinator` type with the advisor as the sole entry. Because it never delegated, the move to the newer type switched off both delegation and dynamic workflows:

```python
multiagent = {
    "type": "multiagent_20261001",
    "advisor": {"type": "enabled", "model": advisor_model},
    "subagents": {"type": "disabled"},
    "workflows": {"type": "disabled"},
}
```

**Do not port the analyst to Amazon Bedrock as is.** Bedrock has no advisor models, and the only `multiagent` shape it takes is `{"type": "coordinator", "agents": [...]}`.

**Headers.** On the other platforms, `multiagent_20261001` depends on the `managed-agents-2026-04-01` beta header. Our calls go through `client.beta.agents` and `client.beta.sessions`, where the SDK sets it automatically. Should the API reject the type, report the error text and leave the beta headers as they are.

**The build team.** This is a coordinator with a roster, meaning agents listed in `subagents.predefined_agents`. None of them sets `model.inference_geo`, the field that pins an inference geography. The pins have to be uniform: one value across the coordinator and all members, or unset everywhere. Adding a single pinned agent to this roster produces a 400 validation error on save. The same 400 appears at `sessions.create()` if a `model` override changes a pin so that the values no longer match, so a roster that saved cleanly can still fail later.